**We listed two issuers in `authorization_servers` so Claude can try the backup when the first doesn't work out. That's how it behaves, right?**

It doesn't. Claude's OAuth client uses only the first entry in the `authorization_servers` field of your remote MCP server's protected resource metadata, and it doesn't fall back to later entries. Your second issuer won't be tried.

The field must list your authorization server's issuer URL, so place the primary issuer, the one you want Claude users to sign in through, at the front of the list. This is one of the points where Claude is more specific than the MCP authorization specification, and it applies on claude.ai, Claude Desktop, Claude mobile, Claude Code, and Cowork alike.